Match settings on a Linked billing (beta) app define which tokens `auth.claude.com`, Anthropic's authorization server, treats as coming from the app. On the **Client authentication** tab in the Claude Console, a developer sets either a **Subject pattern**, compared with the token's `sub` claim, or claim conditions under **Advanced match options**. Any token from the app's identity provider that matches is accepted, so the settings should be as narrow as the back end allows.